Every few days Marcus messages each team lead at his software agency to ask whether their workspace has the special access the agency was approved for. The replies are slow and often guesses.

The Claude Console already shows this in one table. As an organization Admin, Marcus goes to Organization settings > Programs and selects the program, which is the access Anthropic issued to his organization after approval. The program's page opens with a Workspaces table that lists each workspace's status. A workspace marked with an issue does not meet one of the program's requirements yet, and hovering over the issue reveals which requirement is unmet. That distinction matters because a program applies only to API traffic from workspaces that meet its requirements, so the flagged workspaces are the ones Marcus needs to fix.